# Questions and answers: where is the parsed result of a Claude structured outputs call?

When a request to the Claude API uses JSON outputs (structured outputs set through `output_config.format`), the JSON arrives in the response's text content block. SDK helpers convert it into your own type, called `ContactInfo` below, but each language exposes the object differently.

**Where is the object in C#?**
After `client.Messages.Create<ContactInfo>(...)`, each content block offers `Parsed()`. Filter those values by type and take the first:

```csharp
if (response.Content.Select(block => block.Parsed()).OfType<ContactInfo>().FirstOrDefault() is { } contact)
{
    Console.WriteLine(contact);
}
```

**How does Java return it?**
Given a `StructuredMessage<ContactInfo>` named `response`, stream the content down to its first text block. Calling `text()` on that block produces the typed instance:

```java
ContactInfo contact = response.content().stream()
    .flatMap(block -> block.text().stream())
    .findFirst().orElseThrow().text();
```

**Why can Go code ignore the returned message?**
The destination is named in the request. You declare `var contact ContactInfo`, a struct with `json:"..."` tags, and set this field of `anthropic.BetaMessageNewParams`:

```go
OutputConfig: anthropic.BetaOutputConfigParam{
	Format: anthropic.BetaJSONOutputFormatParam{Schema: &contact},
},
```

The Go SDK builds and transforms a schema from the struct, then unmarshals the reply into `contact`.

**Is that Go pattern stable?**
No. A struct as the schema is a beta capability in the Go SDK, used through `client.Beta.Messages.New`. Code that calls the stable `client.Messages.New` supplies a raw JSON schema instead.

**Is the PHP result always an object?**
It is only when parsing works. Otherwise `$message->parsedOutput()` gives `null` or an error array, so test the type before reading fields:

```php
$contact = $message->parsedOutput();
if ($contact instanceof ContactInfo) {
    var_dump($contact);
}
```